**Design note: a release log for Plugin uploads in Claude Enterprise**

Our tool calls the Plugins API endpoint `POST /v1/organizations/plugins/{plugin_id}/versions` to add versions to organization-owned Plugins, and it writes one log row per attempt. The API is limited to Claude Enterprise organizations; Claude Platform (Claude Console) organizations and organizations with HIPAA readiness enabled have no access.

**Contents column.** We copy `components`, the array describing what the version contains. A sample entry is `{"description": "description", "name": "review-pr", "type": "skill"}`, and we display `type` and `name` together. The array may be null when contents were not enumerated, so the column is nullable.

**Scan columns.** `content_scan` is the version's content scan. The sample object `{"assessment": "warn", "reason": "credential_exposure", "status": "completed"}` has three keys, and each gets a column. A null `content_scan` is shown as "not scanned", because that is what null means for this field.

**Uploader column.** `created_by` says who uploaded the version. In the sample response it carries `email_address`, `type` with the value `user_actor`, and a `user_id` such as `user_01WxYzAbCdEfGhJkMnPqRsTu`. When it is null, we show "not recorded".

**Failure columns.** We store the HTTP status and the value of `error.details.error_code` separately. Status 400 covers three codes on this endpoint, `cmek_key_disabled`, `cmek_key_network_blocked` and `unsupported_charset`, and a status-only log could not tell them apart. Status 403 accompanies `sandbox_egress_restricted`. The endpoint has further codes under 409 and 503 and can return general HTTP errors too, so the code column accepts any string or stays empty.